**Granting Secret Manager access to the Agent Proxy on a Google Cloud VM**

Reading `gcp-secretmanager:` values from a VM takes two settings for Claude Code's self-hosted Agent Proxy: the `cloud-platform` scope on the VM, and the Secret Manager Secret Accessor role restricted to the secrets the proxy needs. Stop there for that material, since the identity is available to every process running on the machine. The role goes to whichever identity the proxy reads as. That is the one named by a credential file if there is one, and otherwise the VM's attached service account.